**Q: Say I'm in a busy Slack channel and want to ask Claude something without breaking into the discussion. How do I do that?**

A: Use the AI assistant panel, one of the three ways to reach Claude in Slack that Anthropic described at its October 1, 2025 launch. To open it, click the Claude icon in Slack's AI assistant header, which you can do from any channel. The panel gives you access to Claude without interrupting the conversations going on around you. The two other routes Anthropic lists are a private direct message with @Claude and mentioning @Claude in a thread, which adds Claude to that thread.